With Workload Identity Federation (WIF), code in CI, on a server or in a cluster calls the Claude API as a service account, meaning a named identity in your organization that isn't a person. Its access is scoped to one workspace. The method depends on an identity provider, a service that gives the workload a signed token saying what it is. GitHub Actions, AWS, Google Cloud and Kubernetes all issue such tokens.